A hotel chain's reservations assistant depends on a Claude Enterprise MCP tunnel whose server certificate the chain supplied itself. The signing certificate authority (CA) is nearing expiry, and the draft change ticket begins with "remove the old CA". That would break things, since requests fail at once on any install still using a revoked CA.

After preparing for the replacement, the procedure for a supplied server certificate runs in this order:

1. Record the old CA's fingerprint.
2. Create the new CA.
3. Add the new CA to the tunnel, with an Owner.
4. Deploy a server certificate from the new CA on every install.
5. Stop serving the old certificate.
6. Test the tunnel with a tool call.
7. Have an Owner revoke the old CA.

A tunnel allows two CAs, so old and new can both be listed from step 3 until step 7.